**How does `read:org_audit` differ from `read:plugins` when it comes to the Claude Enterprise Plugins API? They both look read-only to me.**

Both grant every `GET` endpoint of the Plugins API, archive downloads included, but they differ at the edges.

`read:org_audit` is a read-only scope meant for security-audit integrations, and it reaches further outside plugins: it also grants the User management and Compliance API read endpoints. Inside the Plugins API it is narrower in one respect. It does not grant marketplace validation, the check of marketplace content before you connect it, while `read:plugins` does.

A key with only `read:org_audit` also cannot write anything. Uploading a plugin, changing its served version or deleting it requires `write:plugins`.